A per-user Claude Tag cost report may not fit in a single response, so a script that stops after one call can miss rows. Collecting the full set means sending the same request again with a `page` parameter, whose value is copied from the previous response's `next_page`, until nothing is left. On `/v1/organizations/analytics/cost`, the beta cost endpoint of the Claude Enterprise Analytics API, the signal that another request is needed is `has_more` set to `true`.